Anthropic's guide "Best practices for computer and browser use with Claude," dated May 13, 2026, states which models its advice covers. Unless noted otherwise, the recommendations apply to the Claude 4.6 family, which the guide lists as Opus 4.6, Sonnet 4.6 and Haiku 4.5, and to Claude Opus 4.7. Where advice differs between the 4.6 family and Opus 4.7, the guide says so inline. Anthropic describes the findings as based on internal experimentation and says they may be updated as new models and techniques emerge.